**What `modernize-verify` shows the user**

`/code-modernization:modernize-verify`, in the Code Modernization plugin, follows the building of its proof pack, the script-computed verification, with a fixed presentation. Claude shows the user the verdict per module, the reasons word for word, the P0 rule table for a rewrite, any folder listed as test tooling (not judged), what the proof does not prove, and the blank sign-off block. Claude must not soften a reason or change a verdict. If it thinks a rule is wrong, it says so and leaves the file as it is.